The debug panel of a hiking trail recommender prints `stdout` from every piece of code output in Claude's responses. On some requests that use `web_search_20260318`, the panel throws a missing-field error, and the developer suspects a malformed response.

The response is valid. A Claude API request can return `code_execution_tool_result` blocks when another tool in it lists code execution in its `allowed_callers`, as `web_search_20260209` and later versions do by default. Such a block may hold an `encrypted_code_execution_result`, and that result has the field `encrypted_stdout` instead of `stdout`. Code that reads `stdout` unconditionally finds nothing there.

The fix is to check what the `code_execution_tool_result` block contains before reading from it. When it is an `encrypted_code_execution_result`, the panel should expect `encrypted_stdout` and not look for `stdout`.